**Eight memory stores per session, split by owner or access rule**

The memory store maximum for one Claude Managed Agents session is 8. Memory stores are a beta feature: collections of text documents that survive after a session ends. Having several slots lets each part of memory follow its own owner or access rule. One common arrangement attaches a single read-only store of standards, conventions, or domain knowledge to many sessions, while every session also receives a distinct read-write store for what it needs to record.